**`.env` as the record of a Compose tunnel's release**

`.env`, found in the deployment directory of a Claude Enterprise MCP tunnel that runs on Docker Compose, contains the image digests of that deployment. Anthropic publishes `sha256` digests for the proxy image `tunnel-gateway` and the tunnel client image `tunnel-client` with each release. The release whose published digests match the ones in `.env` is the release of your deployment.